**Our Python service is all asyncio. Can I `await` calls on `AnthropicFoundry`, or is there something else for that?**

A dedicated class exists for this: `AsyncAnthropicFoundry`. It is the asynchronous Foundry client in the Anthropic Python SDK, created with `api_key` and `resource` (your Foundry resource name), and you await its `messages.create` call:

```python
import asyncio
from anthropic import AsyncAnthropicFoundry

async def main():
    client = AsyncAnthropicFoundry(
        api_key="...",
        resource="my-resource",
    )

    message = await client.messages.create(
        model="claude-sonnet-5-6",
        max_tokens=1024,
        messages=[{"role": "user", "content": "Hello!"}],
    )

    for block in message.content:
        if block.type == "text":
            print(block.text)

asyncio.run(main())
```

Here the request to `claude-sonnet-5-6` lives inside `async def main()`, and `asyncio.run(main())` starts it. `AnthropicFoundry` is the synchronous client, whose calls are made without `await`.